A team whose Claude agent falls short on quality may be tempted to attach a second, stronger model right away. Two cheaper checks come first. The team should see what its present model scores and costs across effort levels, because that is where most workloads end. If no level closes the gap, it should price the stronger model by itself at low effort. The first check is called an effort sweep, and the rule behind both is to tune one model before adding a second.